**Q: What's the expression syntax for conditions in a Claude Approvals policy? Can I use `==` and `&&`?**

A: Use `=` and `AND` instead. A condition in `.claude/approvals.yml` is `true`, `false`, or one double-quoted string with the name of a fact or a classifier on the left. A fact comes from the pull request or its repository, as in `"pr/files_changed > 50"`. Classifier forms include `claude/code_review = pass` and `repo/change_risk <= medium`. The operators are `=`, `!=`, `<`, `<=`, `>`, and `>=`. Join parts with `AND` and `OR` in capitals, and use parentheses when you mix the two.

```yaml
    override:
      - if: "claude/code_review = pass AND (pr/files_changed <= 5 OR repo/change_risk <= medium)"
        verdict: { claude: approves, seats: 1 }
```